A server URL that matches a Connectors Directory listing makes Claude treat the connector as that directory connector. The directory rules for embedded sites, which are websites that an MCP App loads in an `<iframe>` inside its view, then apply to it. Under a Community listing, Claude blocks the origin, so a site that loaded while the developer was testing is blocked.